**Q: New here. After Claude Code writes a part of the Ship Your First Managed Agent workshop, do I need to remind it to test the thing?**

You shouldn't need to. The workshop's CLAUDE.md in anthropics/cwc-workshops tells Claude Code that participants will not ask for the check, so it must always run it itself:

```
python check.py --part N
```

Here `N` is the part number. The script drives the live API and prints PASS or FAIL per part. Claude Code is told to fix whatever fails and run the check again until it passes.

It then explains its work in three short bullets: what changed, which Claude Managed Agents concept the change uses, and where to see it in the dashboard. It is also told to stop there, suggest what to try in the dashboard, and say what to type for the next part.